# Glossary: five terms for structured outputs in the Claude SDKs

Structured outputs is the Claude feature in which a request carries a JSON schema describing the JSON that Claude should return. It supports a subset of the JSON Schema language. The terms below come up when an SDK prepares that schema or reads the reply.

**Schema transformation.** Most Claude SDK helpers rewrite a schema that uses unsupported features before sending it. Constraints such as `minimum`, `maximum`, `minLength` and `maxLength` are taken out, and each one is written into the description of the field it came from. An integer field declared with `minimum: 100` is sent as a plain integer whose description gains the text `{minimum: 100}`.

**Object closing and format filtering.** The same helpers make two further edits during transformation. Every object receives `additionalProperties: false`, and string formats are cut down to those on the supported list.

**Local and remote validation.** In the Claude Java SDK, `outputConfig(Class<T>)` checks the schema derived from the class without sending any request, which is local validation. Remote validation is the API's own check of the schema on receiving the request. The two can disagree: with an outdated SDK version, the local check might refuse a schema that the API accepts.

**Generic type erasure.** Java keeps generic type information for fields in a class's metadata but erases it in other scopes. A schema can therefore be derived from a field like `BookList.books` of type `List<Book>`, while a local variable of that same type yields no valid schema.

**`MessageAccumulator`.** This Java SDK class collects the JSON strings that arrive in stream events. Streaming code needs it because deserialization has to wait until the complete response is in hand.